**Get Connector Usage and the session counting change**

Get Connector Usage, an endpoint of the Claude Enterprise Analytics API, reports `individual_auth_distinct_user_count` and `managed_auth_distinct_user_count`. The session counting change announced November 20, 2026 could lower both by leaving out some users of the chats that it reached. A fix announced November 23, 2026 includes most of those users for most organizations. It applies to data for November 19, 2026 (UTC) and later, and it does not recount earlier days. Other counts from the connector, skill, and plugin usage endpoints can be higher or lower because of the session change.